**`ChatMessage.Send`, `ChannelMessage.Send` and `Chat.Create`**

These are the three Teams write permissions of the Microsoft 365 connector for Claude Desktop in Claude for Government. `ChatMessage.Send` lets Claude send messages in Teams chats that the member already has. `ChannelMessage.Send` lets it post messages to Teams channels. `Chat.Create` lets it start new Teams chats. An administrator selects each one under **Access** on the **Microsoft 365** card of the Config page, and each selected permission must also be added and approved on the Entra app registration.